**Where a person lets Claude into their account with a developer**

When someone signs up with Claude while adding a connector (beta), Claude's approval page covers the developer's question of who the person is. Allowing Claude to access the person's account with the developer happens elsewhere, on a page that the developer must have before building the feature. That page, where a person grants account access to an OAuth client such as Claude, is called the permission screen.